On a hiking-trail advisor built with Claude, the developer keeps test questions in one file and scores in another, joined by row number. The newest prompt has not been run on every question yet, so the rows no longer line up.

The hillclimb state schema (v2), the `state.json` format that an adapter writes and the renderer turns into `report.html`, keeps scores with the case. Each `Example` (one row of the eval set) has a required `results` field that maps a variant id to an array of `RepResult` objects, one per repeated run (rep). A variant with no runs for that case may have an empty array.

```json
{
  "id": "trail-07",
  "prompt": "Suggest a shaded loop under 5 km.",
  "results": {
    "baseline": [
      { "scores": { "helpful": 1 } },
      { "scores": { "helpful": 0 } }
    ],
    "v1": []
  }
}
```